`ant '@completion'` provides shell completion for Anthropic's `ant` CLI, the command-line client for the Claude API. It takes one shell name: `zsh`, `bash`, `fish` or `pwsh`. The quotes around `@completion` have to stay, because PowerShell treats the unquoted word as a variable and drops it.

```sh
ant '@completion' zsh
```